**Four conclusions that "idle" does not support in Claude Managed Agents**

The word `idle` appears both in the `session.status_idle` stream event and in the status returned by `client.beta.sessions.retrieve()` in the TypeScript SDK. Each of the following inferences from it is unsafe.

*"The turn is finished."* Sessions pass through idle in the middle of work: between tool executions that run in parallel, while a `user.tool_confirmation` is due, and while a `user.custom_tool_result` is due. Read the event's `stop_reason.type` before leaving the stream loop.

*"There is always something for my client to answer."* On a self-hosted sandbox, a `requires_action` idle can arrive with no `ask`-state `agent.tool_use` or `agent.mcp_tool_use` and no `agent.custom_tool_use` outstanding. In that case the worker failed its claimed work item, commonly on a memory-store mount error that only the worker host logs. Waiting will not clear it; surface the problem, fix the host and send `user.interrupt` so the work is queued again.

*"The session can be deleted right now."* The stream event runs slightly ahead of the queryable status, so an immediate `sessions.delete()` or `sessions.archive()` sometimes fails with a 400, "cannot delete/archive while running." When the user has asked for cleanup, call `retrieve` repeatedly, for example 10 tries at 200 ms intervals, until `status !== 'running'`. If about 2 seconds pass without that change, skip the cleanup and let the session settle or escalate.

*"A retrieved status of `idle` makes archiving harmless."* With a workflow run open, either call might still return a 400, and a successful archive ends the run. Have the agent stop its runs, or wait until each one has ended, before archiving or deleting.